List Users and Get User are the two read operations for organization members among the Claude API's beta Organization endpoints. List Users returns the members of the organization. Get User takes a user ID in the path and retrieves that one member. Both are `GET` requests under `/v1/organizations/users`.

```
GET /v1/organizations/users
GET /v1/organizations/users/{user_id}
```